**Q: If one bad request is in my Claude message batch, does the whole thing fail? How do I tell which ones went wrong?**

A failing request does not affect the others. The Message Batches API processes every request independently, and no data leaks from one request to another.

To find the problems, retrieve the results and read the `result` field that each request carries. It shows one of four outcomes: `succeeded`, `errored`, `canceled`, or `expired`. Results marked `errored` include additional error information that helps you diagnose the cause. Use each request's `custom_id`, the identifier you assigned at creation, to trace a failure back to its input.